Claude Platform's `web_fetch` tool shows "Eligible" for zero data retention (ZDR), with two qualifications. First, restrictions apply to Covered Models. Second, `web_fetch_20260209` and later versions are left out of Legacy ZDR and EFS ZDR by default, since they use dynamic filtering (code that Claude runs to filter fetched content). The basic version, `web_fetch_20250910`, has no dynamic filtering and is not affected by that default exclusion.